Keeping an email for reuse in GoHighLevel means saving it as a new template, and templates sometimes need a different text, subject or name. Those tasks, along with listing the email templates that exist in GoHighLevel, go to a single skill in the Email Marketing for GoHighLevel plugin listed on claude.com. That skill is `manage-email-templates`.